Of the three AWS accounts behind a film-script breakdown service, one sends its requests to Claude Fable. The team lead wants to push all three through the same no-retention checklist on Amazon Bedrock this week.

Setting up zero data retention (ZDR) for end customers treats the Claude Fable account differently at two points. At the start, tell the Anthropic account team which AWS accounts you plan to use and which of them serve Claude Fable, then wait for their answer before opting that account in to AWS's program.

Later, the setup changes an account's retention mode to `none`, which makes Amazon Bedrock block any model that would store requests or responses. That mode can block Claude Fable. Leave the mode as it is on any account or project that serves Claude Fable, and contact the Anthropic account team instead.